# Weekly status posts with Claude Tag

By the time a team's weekly status is due, most of its content already exists. Decisions were made in the week's channel threads, and open items sit in the team's tracker, the tool that holds its tickets. What remains is gathering: someone has to collect the decisions, collect the open items, and check what the threads say against what the tracker shows.

Claude Tag can take over that gathering. Claude Tag is Claude working inside a team's channel, where it is added as @Claude. Two conditions have to be met for a weekly status post: Claude Tag is in the team's channel, and the team's tracker is connected. With both in place, the team sets up a routine, which is a piece of standing work that Claude runs on a schedule. On each run, Claude pulls together the week's information and posts a digest in the channel.

The routine covers three jobs that a person would otherwise do by hand:

- collecting the decisions from the week's threads,
- collecting the open items from the tracker,
- comparing the threads with the tracker.

What Claude posts is a draft. It appears in the team's own channel, where the people who did the work can read it first. Any team member who spots an error can reply to correct it. The project lead then forwards the status on to whoever needs it. Claude assembles the material, the team reviews it in the channel, and the project lead handles the forwarding.